# Troubleshooting: Create Federation Rule calls that fail

This entry covers failed requests to the Claude API's beta Create Federation Rule endpoint, `POST /v1/organizations/federation_rules`. The endpoint creates a rule that lets JWTs from an external OIDC issuer be exchanged for OAuth access tokens.

**The response is HTTP 403.** Read `error.details.error_code` in the response body, which is where this endpoint puts its own error codes. The code specific to this endpoint is `sandbox_egress_restricted`, and it arrives with status 403. Like any method, the endpoint can also return the general HTTP errors, so the status alone does not identify the code.

**The credential is refused.** Check what follows `Bearer` in the `Authorization` header. An Admin API key does not work here. The endpoint requires an OAuth access token with the `org:admin` scope, from `ant auth login --scope org:admin` or from a workload identity federation rule. A working curl request goes to `https://api.anthropic.com/v1/organizations/federation_rules` with these headers:

```
Content-Type: application/json
anthropic-version: 2026-10-21
Authorization: Bearer <token>
```

**The response is HTTP 400.** Invalid references are rejected with this status, since the issuer and the target service account must already exist in the same organization. Prefixes help to spot an ID pasted into the wrong field. IDs such as `fdis_01SDCCSbTxrXDpWc1phhtcfK` name a federation issuer and go in `issuer_id`. Those beginning `svac_` name a service account and go in `target.service_account_id`, and those beginning `wrkspc_` name a workspace and go in `workspace_id`. An `fdrl_` ID identifies a created federation rule. A non-empty `attributes` value also produces a 400, because that parameter is not yet supported.

**The response is HTTP 409.** Rule names are unique within the organization, and the `name` you sent is already taken.